# Design note: what a PR Steward session can reach on a bot's pull request

**Purpose.** PR Steward can attempt fixes on pull requests that another service's bot opens, once a github.com repository lists that bot in `.claude/skills/steward/SKILL.md`. This note records what to settle before any bot is listed.

**Which bots qualify.** A bot goes on the list only if its pull requests are trusted as much as those of a teammate who has write access. Bots whose pull requests carry commits from outside contributors, such as a mirror or import bot, stay off.

**Branches.** A session isn't confined to the pull request's branch. It can push to any branch in the repository that GitHub lets the Claude GitHub App push to. The default branch and the release branches therefore get branch rules. The app stays off their bypass lists, and so does the git identity of the runner in any self-hosted environment.

**Workflow files.** The app's installation may grant write on workflows, which lets PR Steward push changes to them. Where it does, a session can create a new branch holding a workflow file, and GitHub Actions can run that file with the Actions secrets. The rules protecting the default and release branches don't extend to the new branch, so this permission needs its own check.

**Environment and credentials.** Both are limited to what PR Steward needs for building and testing the code. Timing matters here, because an environment's setup script can run on the pull request's branch before Claude Code launches. A script that installs the repository's dependencies can execute the updated dependency's code before PR Steward has started work.